**Delete User Profile with curl at api.anthropic.com**

Delete User Profile, a beta endpoint of the Claude API, can be called from a shell with curl against `api.anthropic.com`. The command sets the method with `-X DELETE`, places the profile's ID in the URL through `$USER_PROFILE_ID`, sends `anthropic-version: 2026-10-21`, and passes the API key as a bearer token in the `Authorization` header. The profile's ID should no longer be sent by the application before this runs.

```bash
curl https://api.anthropic.com/v1/user_profiles/$USER_PROFILE_ID \
    -X DELETE \
    -H 'anthropic-version: 2026-10-21' \
    -H "Authorization: Bearer $ANTHROPIC_API_KEY"
```